**List RBAC Group Claude Code Managed Settings**

This operation in the Claude API's beta Organization endpoints returns the organization's RBAC (role-based access control) Groups that have Claude Code managed settings. The list is sorted by precedence, and the group with the highest precedence appears first. It is a `GET` request on the `rbac_groups` path, with no group ID:

```
GET /v1/organizations/claude_code/managed_settings/rbac_groups
```